Claude Code sessions on Windows could first message and discover a user's other sessions in version 2.1.239; macOS and Linux already had the feature. Messages go through `SendMessage`, and discovery goes through `ListAgents`. As of that release, a session can learn from `ListAgents` the name its peers address it by, and live teammates show up both there and in `/list-agents`. Anthropic's changelog calls the feature cross-session messaging.